`enabledPlugins` and `extraKnownMarketplaces` are two keys in Claude Code settings that declare the intended plugin setup. The first lists which plugins should be on, keyed by plugin id. The second lists which plugin marketplaces, the sources you install plugins from, should exist. Both state intent only: Claude Code still has to fetch the files to disk and load them into a session. This entry declares a plugin as on:

```json
{
  "enabledPlugins": {
    "formatter@team-tools": true
  }
}
```